Two roles work with the Amazon S3 Case bucket in Enterprise Frontier Safeguards (beta): triage and reviewers. Both read Anthropic's requests to investigate messages, called Safety Cases, at one file each under `review-cases/`. Both also read the Safety Notices that Anthropic writes as files, which are under `review-notices/`. Reviewers are the ones who need the Transcript of each message in a case, found under `transcripts/flagged/`. Writing is a reviewer task as well: your response file for each case goes under `review-responses/`.